**Placing a label in the middle of a PowerPoint shape**

Centering text in a shape takes one change per direction, made on different elements, according to the XML patterns in the pitch-deck skill of the Pitch Agent plugin (anthropics/financial-services). Left-to-right centering is a paragraph setting, while top-to-bottom centering is a setting on the shape's text body properties. The skill's filled-rectangle example applies both to its label.

```xml
<a:bodyPr rtlCol="0" anchor="ctr"/>  <!-- Vertically centered text -->
<a:pPr algn="ctr"/>  <!-- Horizontally centered -->
```

The horizontal attribute is `algn="ctr"` on `<a:pPr>`, and the vertical one is `anchor="ctr"` on `<a:bodyPr>`.